A travel agency's admin glances weekly at the settings page for the link between Claude and the itinerary system. No warning shows, so she tells the team that nothing is close to expiring.

A quiet page proves less than that. The page of an MCP tunnel in Claude Enterprise warns 30 days before the last valid connect token or certificate authority (CA) expires, and the warning has three gaps:

- The server certificate is never included.
- Nothing appears while another install of the tunnel stack has a token or CA that lasts longer.
- With the **Your own CA** option, the CA must be replaced more than 90 days early, so 30 days' notice is too late.

Her agency runs two installs, so one could near expiry unannounced. She sets a reminder per credential and has the server certificate's date checked in each install.